**api-policy.sh: a hook that backs a skill's rule**

`.claude/hooks/api-policy.sh` is Claude Academy's example Claude Code hook for an insurer's repo. After each edit to an endpoint file in `claims-api/routes/`, it runs `scripts/check-endpoints.sh`, the script that the `secure-api-review` skill already names. That script fails when a field tagged `pii` in the OpenAPI schema reaches a log call or a raised error. The hook needs `jq`, and reports an unchecked edit if `jq` is missing or fails.

```bash
#!/bin/bash
# Backs rule 4 of the secure-api-review skill with the same script the skill runs.
file=$(jq -er '.tool_input.file_path') || {
  echo "API policy hook: jq is missing or failed, so this edit was not checked." >&2
  exit 2
}
case "$file" in
  */claims-api/routes/*.py) ;;                   # an endpoint, in the repo or a worktree
  *) exit 0 ;;                                   # not an endpoint
esac
cd "${file%/claims-api/routes/*}" || exit 2      # the checkout that holds the file
if ! found=$("$CLAUDE_PROJECT_DIR"/scripts/check-endpoints.sh "${file#"$PWD"/}"); then
  echo "secure-api-review rule 4: a pii field reaches a log or an error message." >&2
  echo "$found" >&2
  exit 2
fi
```